Claude Tag's recurring metrics reports in Slack stay easier to read when the scheduling message names the format. In this prompt, the format is a chart plus two lines:

```text
@Claude every morning at 8, post yesterday's key metrics as a chart with a two-line summary of anything unusual.
```

Stating the shape up front keeps the recurring post scannable instead of letting it grow each day.